**I run a platform team, and my worry with AI agents is not being able to tell afterwards which one did what. How does GitLab say it handles that?**

GitLab's Claude Marketplace listing addresses this under the heading "Watch every agent's action." It says each agent action carries three things: an identity, a policy path, and an audit record. The stated purpose is that platform and security teams can see, attribute, and control what agents do. Attribution is the part that answers your question, since it means tracing an action back to where it came from. According to the listing, this applies to each action taken by an agent in GitLab.